**Is there a waiting period or a support ticket involved in getting my data out of Claude Managed Agents? I have a pile of old experiments to clear.**

Neither one. You control this data and can remove it through the API at any time. Clearing an experiment takes two separate actions:

1. Delete the sessions. Claude Managed Agents (in beta) stores conversation history, sandbox state, and outputs server-side, and session transcripts persist until you delete them.
2. Delete any files you uploaded. This is its own step, apart from deleting the session.

If an experiment used an uploaded spreadsheet, for instance, plan one deletion for the session and another for the spreadsheet.